**Q: Clinical Trial Forecast integrator: what does it read?**

Three inputs. In Anthropic's Clinical Trial Forecast skill (GitHub repository anthropics/life-sciences), the integrator prompt directs the agent that keeps one report section's synthesis up to date, and it names these files:

```
knowledge/{{section}}.md
topics/{{section}}/SECTION.md
research/{{iteration}}/
```

The first is the current synthesis, and the prompt warns that it may not exist yet. The second holds the extracted evidence for that report section. The third is the folder containing the new research answer files, which the prompt lists through its `{{answer_files}}` placeholder. In these paths, `{{section}}` and `{{iteration}}` are template placeholders. The first file is also the output target, since the agent rewrites `knowledge/{{section}}.md` after reading.